**`"drop_block"` after trimming turns yourself (Claude API)**

`"drop_block"` is one of two options on the Claude API when your own code summarizes older turns or cuts them with no summary. The other is removing the thinking from the turns you keep. On models with preserved thinking, including Claude Opus 5.5 and Claude Opus 5.6, one of the two is needed because the cut invalidates the kept turns' thinking. Every later cut invalidates it again, so trim seldom and take large steps. If the goal is clearing old tool results, context editing is the feature to use instead.